The Usage and Cost Analytics API lets a Claude Platform organization monitor consumption and cost at the workspace level, a workspace being a division of the organization's API usage. The default workspace needs no special handling when results are filtered or grouped by workspace: its usage and costs are reported under its own `wrkspc_` ID. The legacy Usage and Cost API differs here, since its reports show `null` as the default workspace's `workspace_id`.